# Questions and answers about `build-zoom-rest-api-app`

**What is it, and where does it live?**
It is the Zoom REST API reference skill of the Zoom plugin, a partner-built Claude plugin in Anthropic's knowledge-work-plugins GitHub repository. Within the plugin the file is `skills/rest-api/SKILL.md`, and the skill is also written `/build-zoom-rest-api-app`.

**At what stage of a project is it meant to be used?**
Its description places it after the choice of an API-based workflow, when the work calls for endpoint selection, resource-management patterns, OAuth requirements, rate-limit awareness or API error debugging.

**Which phrases does it list as triggers?**
The list has general terms like "rest api" and "zoom api", and specific ones like "api create meeting", "/v2/meetings", "recordings api", "server-to-server oauth", "account_credentials", "webhook verification", "crc" and "download_url". Error text appears as well: "access token is expired", "invalid access token" and "does not contain scopes".

**How does it help find the method and path of an endpoint?**
Most domain files under its `references/` folder are, by the skill's account, aligned to Zoom's official OpenAPI inventories at `https://developers.zoom.us/api-hub/<domain>/methods/endpoints.json`. The skill says to use those files as the local authority for method and path discovery. Zoom's official documentation is the API Hub, https://developers.zoom.us/api-hub/.

**Which subjects have linked reference material?**
Meetings has create, read, update and delete (CRUD) operations, types and settings. Users has provisioning and management. Recordings has cloud recording access and download, and AI Services has the Scribe endpoint inventory.

**Does it mention another way to query Zoom?**
Yes. It links GraphQL Queries, an alternative query API that it labels beta.